**Check prompts and tool calls** is an Inference hooks setting that should stay on alongside file checks (beta, Claude Enterprise). When the Claude app reads a plain text or code file and sends its text with the message, that text gets no file check, and only a prompt check can see it. The coverage has a limit: of a long text, a prompt check might see only part, or nothing.